**`log-external-gateway.zoom.us` in Zoom Video SDK for Web apps**

`log-external-gateway.zoom.us` is the host named in CORS (cross-origin resource sharing) errors that a Zoom Video SDK for Web app can produce. The video-sdk/web skill of the partner-built Zoom plugin, in the anthropics/knowledge-work-plugins repository, calls these errors harmless. It explains that COOP/COEP headers (Cross-Origin-Opener-Policy and Cross-Origin-Embedder-Policy) block telemetry requests, and that the errors do not affect SDK functionality.